How much integration work does it take to collect records of Anthropic employees viewing your Claude content? With the Compliance API already on, there is no endpoint to add and no credential to issue: the records join your Activity Feed under your current Compliance Access Key, and your audit, export and SIEM integrations keep applying. With it off, turn it on and create a key. The feature supplying these records to eligible customers is Access Transparency.